**Turning off the 1M context window in Claude Code**

On February 20, 2026, Claude Code 2.1.50 extended the full 1M context window to Opus 4.6 (fast mode). Users who did not want 1M context window support received a way to disable it in the very same release. The off switch was an environment variable, and its name is `CLAUDE_CODE_DISABLE_1M_CONTEXT`.